**When is a month of Claude spend final?**

A finance team closing September might want a day after which the month's Claude cost stops moving. No such date exists: values already reported may be revised at a later point. New usage also takes time to show up, usually no more than 4 hours and sometimes as long as 24. These timings belong to the beta Usage and Cost Analytics API. Its predecessor, the legacy Usage and Cost API, typically showed usage in roughly 30 minutes and reported cost daily.